To find an earlier conversation by its words, an agent can run a full-text search with `search_threads` or `search_messages`, which cover threads and messages respectively. Whole conversation threads can also be listed, read, labeled and deleted, using the four tools `list_threads`, `get_thread`, `update_thread` and `delete_thread`. Both the search tools and the thread tools come from the AgentMail connector in the Claude marketplace.